**Entry points for an MCP App**

Entry points for an MCP App are offered in Claude only where available, and the listing condition depends on the connector type. A directory connector, meaning an MCP server listed in Anthropic's directory, can use entry points only under a Verified listing. A custom connector, meaning a server that a user or organization Owner adds by URL, needs no listing to use them.